No synchronization code is needed when the Claude API trims a prompt on the application's behalf. The app goes on holding its complete, unedited history, while the trimming is done by the API ahead of the prompt's arrival at Claude. Choice of model is no obstacle, because all supported Claude models have the capability. The feature is context editing, a beta switched on with `context-management-2025-06-27`, whose server-side strategies are tool result clearing (`clear_tool_uses_20250919`) and thinking block clearing (`clear_thinking_20251015`).